An administrator at an animation studio is writing AWS permission policies for two internal scripts on Claude Platform on AWS. One pulls the organization's activity records into a dashboard. The other checks what jobs are queued for the studio's own sandbox machines. She needs to know which permission each one takes.

Both endpoints reached Claude Platform on AWS in June 2026, each authorized by its own IAM action:

```
GET /v1/compliance/activities    ListComplianceActivities
GET /v1/environments/{id}/work   GetEnvironment
```

The first is the Compliance API Activity Feed, which became available there on June 9, 2026. The second lists pending work for a self-hosted sandbox and arrived on June 10, 2026. The dashboard script's policy should allow `ListComplianceActivities`, and the queue-checking script's policy should allow `GetEnvironment`.